Two checks come before sampling real traffic for an eval of a Claude-powered app: will a retention policy require deleting this data, and does it hold PII (personally identifiable information) that cannot be kept in a repo? Whether the records sit in S3, Datadog, a logging endpoint or a database, `/claude-api build-eval` asks both questions ahead of pulling anything. The data in question, production transcripts or logs, offers higher fidelity than any other input source in that workflow.